**How do I tell a nightly deployment what to do on each run?**

*I've got a Managed Agents agent defined for `ant apply` and want a deployment in `deployments/nightly.md`. Where does the instruction for each run live?*

Write it in the Markdown body. For a deployment file, the frontmatter is the deployment create body, and the text below it is the message that starts each run:

```markdown
---
agent: ../agents/summarizer.md
environment_id: ../environments/cloud.yaml
---

Summarize yesterday's merged pull requests.
```

That frontmatter shows only the references; add the rest of the deployment create body alongside them. The paths are relative to the deployment file, and `ant apply` fills in the real IDs. An agent file differs on this point: its Markdown body is the system prompt.